**503, 400 and `it has no credential` in MCP tunnel setup**

These errors from the setup component of a Claude Enterprise MCP tunnel each have their own fix:

- 503: run setup again later with the same token.
- `it has no credential`: run setup with a new token.
- 400 for a disabled or revoked customer-managed encryption key: have the key turned on again, then run setup again.
- 400 for your organization's configuration: contact your Anthropic account team.